**What JavaScript examples does the Zoom plugin's RTMS skill give for AI integration beyond transcription services, and do they share a structure?**

The AI Integration Patterns file (`skills/rtms/examples/ai-integration.md`) in the partner-built Zoom plugin of anthropics/knowledge-work-plugins includes `@zoom/rtms` examples for real-time sentiment analysis, audio recording with gap filling and multi-format transcript output. All three follow one skeleton. Inside `rtms.onWebhookEvent`, each ignores every event except the three RTMS start events for meetings, webinars and Video SDK sessions, creates a client, registers its callbacks and joins last:

```javascript
import rtms from "@zoom/rtms";

const RTMS_EVENTS = ["meeting.rtms_started", "webinar.rtms_started", "session.rtms_started"];

rtms.onWebhookEvent(({ event, payload }) => {
  if (!RTMS_EVENTS.includes(event)) return;

  const client = new rtms.Client();
  // register callbacks here

  client.join(payload);
});
```